Long turns with a lot of thinking can be cut short without any visible sign, which is a risk when Claude works through an image by repeated zoom calls. A developer who builds the agentic loop for the Claude Cookbook zoom tool, a tool that crops a region and magnifies it, guards against this silent truncation. The safeguard in the Python notebook is the loop's stop-reason handling.